**New Colleague, New Agent: A Comparison**

Anthropic's "Building effective human-agent teams," published June 24, 2026 and written by Kristen Swanson, repeatedly compares agents with human teammates.

**What carries over**

*Learning capabilities.* Assessing a new human colleague and developing working routines takes time, and the article says the same holds for agents. Users have to try many tasks to discover what an agent can do, how to state the goal, what skill files it needs and which prompts work best.

*Earning independence.* Anthropic's teams give agents autonomy in proportion to demonstrated reliability and expand it deliberately. Engineers there have had agents handle 500 bug fixes independently, although the article stresses that this was not the starting point.

*Learning from mistakes.* One Anthropic engineering leader had his agents compile a weekly report with "lessons & missteps" so they would track errors and not repeat them. He gradually assigned them more complex code changes and spent less time steering their daily tasks.

**What is particular to agents**

*Models change.* The article advises retesting tasks as models improve, because prompts may need re-wording and once-helpful guardrails may hold a smarter model back from more creative solutions.

*Roles can be reproduced.* An Anthropic engineering team that kept rosters of human and agent roles found that specific roles help humans see where responsibility lies. Defining a role in skill files made specialization easy, and people across the company could quickly stand up more agents of that type. The team added a release manager agent to deal with new software releases as its projects grew more complex.

The article calls a strong north star (an ambitious guiding goal), clear roles, strong documentation, a shared quality bar and room to learn from mistakes long-known healthy team habits that agents make even more important not to skip. It names agent teams in Claude Code and Claude Tag as places to start.